Work management, CRM, dev, service and campaigns are five areas in which a team may keep its monday.com work. Boards, items, docs and forms in all five can be managed from Claude Cowork, according to a listing in the Claude plugin marketplace. The tool that covers these four object types across these five areas is the official monday.com plugin for Claude Cowork.